An ad-copy generator on `claude-haiku-5-5` starts returning errors, and a teammate suggests the fix that rescued another project: telling the Claude API to drop the bad reasoning. The error persists.

That fix, `thinking.block_binding.prefix_mismatch_behavior` with the `thinking-binding-controls-2026-08-01` beta header, addresses one preserved thinking error: the 400 whose message says "The block is bound to a different conversation," raised when content before a thinking block changed. Several errors resemble it without saying that, and the setting might not clear them:

- a message that stops after "Invalid `signature` in `thinking` block"
- a message that says "cannot be modified"
- a message about `budget_tokens`
- a message about `temperature` or a prefilled reply

Read the full message first. The first two call for general thinking troubleshooting, `budget_tokens` for extended thinking troubleshooting, and the last for a check of those request fields.